**Our whole organization has Legacy ZDR, so I take it none of our workspaces can use Enterprise Frontier Safeguards with our own bucket?**

They can. With the Admin API, attaching your Google Cloud Storage bucket to a workspace on Legacy Zero Data Retention (ZDR) moves that workspace to Enterprise Frontier Safeguards (EFS, in beta). A workspace created with the bucket already attached uses EFS as well, even when the organization has Legacy ZDR.

Creation also serves as the fallback. If an attach fails and its `message` says the workspace can't move to your own storage, create a new workspace with the bucket attached instead.

For Claude Models on Google Cloud (Anthropic managed), talk to your Anthropic account team before attaching, because Sealed Safety Data might go to Anthropic-managed storage at first.